**What do I need to run the Claude Cookbook's async multi-agent orchestration recipe? Special access?**

No special access. The recipe, published June 8, 2026, runs on the public Anthropic Python SDK plus `asyncio` with any API key, and it typically finishes in under thirty seconds. Install the SDK with `pip install -qU anthropic` (in a notebook cell, `%pip install -qU anthropic`), put your key in the `ANTHROPIC_API_KEY` environment variable, and create the async client:

```python
import anthropic

MODEL = "claude-opus-4-8"  # swap for the newest Claude model available to you
client = anthropic.AsyncAnthropic()  # reads ANTHROPIC_API_KEY from env
```

The `claude-opus-4-8` value is a starting point. You are meant to replace it with the newest Claude model available to you.